Late on a Friday, a backend developer named Devon notices that an online shop's product searches have slowed down. The shop stores its data in RavenDB, and Devon doesn't know whether to suspect an index, a task, the storage, or the cluster as a whole.

One plugin in the Claude marketplace covers all of those places. The RavenDB plugin is a local, read-only MCP diagnostics server, and once it is pointed at a RavenDB cluster, an AI agent can use it to inspect six kinds of state: cluster, database, index, task, storage, and performance. The agent can also examine logs, support packages, and read-only data. For Devon, that means aiming the server at the shop's cluster and asking the agent to check index and performance state first, then the logs.